**Q: When is the `pdf` skill in Anthropic's skills repo supposed to kick in? Is it just for reading PDFs?**

It covers much more than reading. The `pdf` skill, defined in `skills/pdf/SKILL.md` in Anthropic's anthropics/skills GitHub repository, is a folder of instructions that Claude loads for PDF work. Its description says to use it whenever the user wants to do anything with PDF files, and also whenever the user mentions a .pdf file or asks to produce one.

The tasks it lists are reading or extracting text and tables, combining or merging several PDFs into one, splitting PDFs apart, rotating pages, adding watermarks, creating new PDFs, filling PDF forms, encrypting and decrypting, extracting images, and running OCR (text recognition) on scanned PDFs to make them searchable.